Why would a Claude Messages API request for a spreadsheet or a slide deck declare a tool for running code? The Skill that does the work needs somewhere to run, and that place is the code execution environment. A request gets it by listing `{"type": "code_execution_20250825", "name": "code_execution"}` in `tools`. Model choice is tied to the same dependency: pick a model from the code execution tool's API support section. This is how Agent Skills, Claude's folders of instructions, scripts, and resources, integrate with the Messages API.